Sales reps at one company have muted their background assistant because it pings them constantly. At another, a rep missed a renewal because the assistant stayed silent. Both product teams face the same question of how talkative it should be.

Anthropic's guide "Building always-on agents" says that, beyond delivery, it's important to tune how many messages the agent sends. An agent that sends too many becomes noisy. One that doesn't send enough misses things the user needs to know.

Anthropic recommends building evals, tests of the agent's behavior, to find the right balance. The guide also gives a starting direction: "In practice, it’s better for the agent to start quiet and then earn more of the user’s attention over time." A team launching a new always-on agent would begin with few messages and increase from there.